Finance at a meal-kit company asks for a break-even estimate before approving a change to the subscriber-support agent. The developer wants to store the agent's unchanging tool descriptions so that the Claude API charges less when they repeat, but he has heard that storing them costs extra.

He is right about the surcharge. With prompt caching, writing tool definitions to the cache carries a 25 percent markup over base input pricing. The markup pays back on the second request that hits the cache; the price of a cache read itself differs by model. For a high-volume agent with stable definitions, enabling prompt caching on those definitions from the start is the suggested first step on Claude Platform, ahead of tool search, context editing and programmatic tool calling. His note to finance adds that caching lowers cost only and frees no context space.